A team that wants its development conventions written down as custom guidelines can have them generated through the Figma plugin for Claude Code. The plugin's marketplace listing shows a related request among its example prompts, "Create design system rules for my React project". The command that produces such guidelines is this one:

```
/create-design-system-rules
```